**Auto mode and allow rules in an unattended SSH session**

Auto mode and allow rules both let Claude take more steps without stopping to ask during a Claude Desktop SSH session, where Claude Code runs on a remote machine. Auto mode is a permission mode that you choose. Allow rules go in `~/.claude/settings.json` on the remote machine. They reduce how often Claude asks while you're away but don't end it, because Claude can stop to ask you something in every permission mode.